**`compact_20260112` stays, `thread` goes, while a call is running**

`compact_20260112`, the edit for compaction at a token threshold, is allowed on a Claude Messages API message thread (beta) in one form only. On a thread that uses it, a `compaction` block may appear while an async tool call is still running. In that case send the full conversation with `thread` removed and the `compact_20260112` edit still present. Keep the messages that came before the block, and pass the block back after them.